**I saved the `messages` list from a call a few steps ago. Could that snapshot be what I summarize, leaving everything newer intact?**

Yes. For keep-tail compaction (beta `compact-2026-09-04` on the Messages API, select models), the end of a request you already made is a cut that meets the kept-thinking condition on position. That condition matters when you send thinking blocks back on a model with preserved thinking. Compact exactly that request's `messages`, and keep whatever the history has gained since. In Python, with the snapshot in `sent`:

```python
recent = history[len(sent):]
summary = client.beta.messages.create(
    model="claude-opus-5-6",
    max_tokens=16000,
    betas=["compact-2026-09-04"],
    messages=sent,
    compaction={"type": "summarize"},
)
if summary.stop_reason == "compaction":
    history = [{"role": "assistant", "content": summary.content}, *recent]
```

The other conditions for kept thinking still have to hold.